**Converse, InvokeModel and resuming paused Claude turns**

Code that reaches Claude through Converse on Amazon Bedrock (bedrock-runtime) can't use Resumable Messages, the beta feature for continuing paused turns. On bedrock-runtime it comes through InvokeModel only. A second gap is AWS GovCloud, where neither bedrock-runtime nor the other Amazon Bedrock option offers it. Apart from those two exceptions, both Bedrock options have the beta. So do Microsoft Foundry, Claude Platform on AWS, the Claude API, and Claude Models on Google Cloud in its Anthropic managed and Google managed forms.